Claude Sonnet 5 has a 1M token context window and 128K max output tokens. The context window is the amount of text, measured in tokens, that the model can work with at once, and the output limit caps how much it generates in one response. Anthropic listed both figures in its changelog among the notes for developers migrating from Claude Sonnet 4.6.